# Gateway and direct connections in the Claude Office add-ins

Claude for Excel, PowerPoint, Word and Outlook can reach Claude models through an organization's own infrastructure. The "Cloud provider or gateway" option on the add-in's sign-in screen leads to a choice of Gateway, Vertex, Bedrock or Azure, and a user who doesn't know which applies should ask the IT team. The four connections have one of two shapes.

In the gateway shape, a proxy sits in the middle. Each request goes from the add-in to the organization's LLM gateway, and the gateway forwards it to whichever provider has been configured.

In the direct shape, no intermediary gateway is involved. The add-in reads the configuration that the admin provisioned, authenticates with an identity provider, and calls the model provider itself. The three direct paths differ in how the user proves identity.

**Bedrock direct** relies on the Microsoft work account. The add-in takes the user's Microsoft Entra ID token, uses it to assume the AWS role that the admin configured, and then calls Amazon Bedrock. The user needs no separate AWS credentials.

**Vertex AI direct** relies on a Google account, specifically the one that the admin authorized through the Google OAuth client created during setup. After Google OAuth authentication, the add-in calls Vertex AI.

**Foundry direct** calls a Microsoft Foundry resource (formerly Azure AI Foundry), and the user's experience depends on what the admin prepared:

- With the Azure resource name and API key pre-filled, the add-in connects automatically.
- With keyless sign-in enabled, the add-in uses the Microsoft work account, and no key is involved.
- With neither, the user types the values that IT provided and selects Connect.